Take an application that triggers 2,500 successful web lookups through the Claude API in a month. Those lookups add $25 USD to the bill, and the content they generate is billed on top of that at standard token costs. The $25 follows from a rate of $10 USD per 1,000 searches, charged in addition to token usage. That rate belongs to the web search tool, the feature that gives Claude real-time web content with cited sources.